**My job tails the last messages of each local session with `order=desc`, and the biggest session answers 400 "too large to read." Try again later?**

No. Don't retry that request. The Compliance API's local session messages endpoint can return this 400 for a page of a very large session. Since yours used `order=desc`, switch to reading the session oldest first from its first page: send neither `order` nor `page`, and set your client's request timeout to at least 5 minutes.

```bash
curl --fail-with-body -sS --max-time 300 \
  "https://api.anthropic.com/v1/compliance/apps/sessions/local/clls_01HxKpLmNoPqRsTuVwXyZaBc/messages" \
  -H "x-api-key: $ANTHROPIC_COMPLIANCE_ACCESS_KEY" \
  -H "anthropic-version: 2026-10-21"
```

Then follow `next_page` until it is `null`. An oldest-first page can return the same error; the Compliance API errors guide entry "Transcript page too large" covers that case.